Finding out what a command does in Claude Code's VS Code extension takes one step in the new look, its newer interface: running `/help` brings up a dialog where every command states what it does. Running `/skills` puts skills at the top of the list. The dialog is named Slash commands, and these improvements shipped in Claude Code 2.1.336.